Getting an answer from Claude Sonnet 5.5 with no up-front thinking takes `thinking: {"type": "between_tools"}` in the Messages API request; `"disabled"` is not the type to use here. The option depends on the effort level, which sets how many tokens the model spends. Requests at `low`, `medium` and `high` accept it, while pairing it with `xhigh` or `max` produces a 400 error. For those two levels, stay with the default mode, adaptive thinking.